The buyer-list skill in the Investment Banking plugin of anthropics/financial-services assesses every strategic buyer in a table of eight columns: Buyer, Sector, Revenue, Strategic Fit, Financial Capacity, M&A Track Record, Likelihood and Priority. Three of the columns come with set ratings. Strategic Fit is marked High/Med/Low, M&A Track Record is marked Active/Moderate/None, and Priority is marked A/B/C.